Ahmed, an API developer at a freight insurer, invalidated an access token early. His API now answers `403` to it, yet Claude keeps sending the same dead token from Slack.

With a Claude Tag authorization server connection, Claude caches the access token that the company's OAuth server issued, and a plain `403` doesn't make Claude discard it. Two responses from the API do:

- a `401`
- a `403` with a `WWW-Authenticate: Bearer` challenge whose error is `invalid_token`

On either one, Claude drops the cached token and exchanges a new one on the next request. The exception is a token that was just issued, which Claude keeps.

Ahmed should change his API to return `401` for an invalid token, or add the `invalid_token` challenge to his `403`.